`skillListingBudgetFraction` is a Claude Code setting that raises the budget for the skill listing, the skill names and descriptions loaded into Claude's context. A value of `0.02`, for example, means 2%, compared with the usual scaling of 1% of the model's context window. The alternative control is the `SLASH_COMMAND_TOOL_CHAR_BUDGET` environment variable, which sets the budget to a fixed character count instead of a fraction.